`trace.get_tracer("my-service")` returns the OpenTelemetry tracer that a Python service uses to open its own span around an Anthropic SDK call. A `with tracer.start_as_current_span("summarize_issues"):` block then wraps the call, so that span contains the SDK span, which contains the Claude API span. Here the wrapped call is `client.beta.sessions.events.send`, from the SDK's beta namespace; `client` is an Anthropic client and `session` is an existing session.

```python
from opentelemetry import trace

tracer = trace.get_tracer("my-service")

with tracer.start_as_current_span("summarize_issues"):
    client.beta.sessions.events.send(
        session.id,
        events=[{"type": "user.message", "content": [{"type": "text", "text": "Summarize the open issues"}]}],
    )
```